**Q: What does the input to AskUserQuestion look like?**

As documented in the plugin-dev command-development skill for Claude Code slash commands, AskUserQuestion takes a `questions` array. Each object in that array has four fields: `question`, the full text shown to the user; `header`, a short label of at most 12 characters; `multiSelect`, a boolean; and `options`, an array in which every entry has a `label` and a `description`. The skill's example asks about authentication:

```typescript
{
  questions: [
    {
      question: "Which authentication method should we use?",
      header: "Auth method",  // Short label (max 12 chars)
      multiSelect: false,     // true for multiple selection
      options: [
        {
          label: "OAuth 2.0",
          description: "Industry standard, supports multiple providers"
        },
        {
          label: "JWT",
          description: "Stateless, good for APIs"
        },
        {
          label: "Session",
          description: "Traditional, server-side state"
        }
      ]
    }
  ]
}
```